**Code review: a Python policy hook for the Claude Agent SDK**

The submitted change registers a `PreToolUse` callback, which runs before tool calls, on a `Bash` matcher. `violates_policy` is the author's own function.

```python
async def check_policy(input_data, tool_use_id, context):
    try:
        if await violates_policy(input_data):
            return {
                "hookSpecificOutput": {
                    "hookEventName": input_data["hook_event_name"],
                    "permissionDecision": "deny",
                    "permissionDecisionReason": "Blocked by policy",
                }
            }
    except Exception:
        return {}


options = ClaudeAgentOptions(
    hooks={
        "PreToolUse": [
            HookMatcher(matcher="Bash", hooks=[check_policy], on_failure="block")
        ]
    }
)
```

**Registration: approved.** `on_failure="block"` belongs on the `HookMatcher`, as written, and needs Python Agent SDK v0.2.177 or later. A TypeScript port would use `{ matcher: "Bash", hooks: [checkPolicy], onFailure: "block" }` inside an `Options` object, a type imported from `@anthropic-ai/claude-agent-sdk`, on v0.3.317 or later.

**The `except` clause defeats the option.** Catching the error and returning `{}` is a valid answer, so the SDK sees no failure and blocks nothing. Remove the `try` so that the error propagates.

**The passing path has no `return`.** When a call breaks no rule, the function falls off the end. Returning nothing counts as a failure, and with `"block"` set every compliant call would be blocked. End the function with `return {}`.

```python
async def check_policy(input_data, tool_use_id, context):
    if await violates_policy(input_data):
        return {
            "hookSpecificOutput": {
                "hookEventName": input_data["hook_event_name"],
                "permissionDecision": "deny",
                "permissionDecisionReason": "Blocked by policy",
            }
        }
    return {}
```

**Don't reuse this shape for `WorktreeCreate`.** A callback on that event has to return `hookSpecificOutput.worktreePath`, so a bare `{}` doesn't meet its requirement.